**`SKILL.md` is just another file, so any edit to it simply gives my skill a new version. Correct?**

With one exception. In the Anthropic Terraform provider, an apply that changes a file in an `anthropic_skill` publishes a new version, and `latest_version_id` shows the newest one. Changing the `name` in `SKILL.md` is different: it replaces the skill, which deletes all of its versions. Changing the resource's `display_name` does the same.

Turn off deletion protection before either change. `deletion_protection` defaults to `true`, and while it's on, a plan that replaces the skill fails. The provider reads the setting from state, so apply `deletion_protection = false` first and make the rename in a later apply.